"Is this only for people who look things up, or is there something in it for me?" Priya asked. She administers Salesforce for a regional nonprofit, and most of her week goes to setup changes that the fundraising staff request.

The Claude marketplace listing for the Salesforce MCP Server, offered as the Beta plugin Salesforce Headless 360, addresses two audiences. Knowledge workers use it for tasks such as asking about pipeline and summarizing cases. The second audience is builders, and according to the listing they can use the Salesforce MCP Server to configure and customize Salesforce. Priya's setup work falls under that description. For more detail, the listing sends readers to the developer documentation at https://developer.salesforce.com/docs/platform/hosted-mcp-servers/guide/headless-360-mcp.html. It also says that access through the server honors Salesforce security, permissions and governance.